The pilot PC at an architecture firm refuses every remote connection from Claude Desktop. Ingrid, the firm's administrator, opens **View details** on the card "Ask your IT team to fix the configured SSH program". She finds no `Claude needs:` line, and the `ssh:` line still contains the literal text `%LOCALAPPDATA%`.

For a per-user OpenSSH client on Windows (an SSH program under the user's `AppData\Local`, supported with Claude Desktop 4.4212.0 or later), that text means Claude Desktop rejected the `sshClientPath` value. The reason is written in `ssh.log` in the logs directory. Ingrid opens the log and finds the last line that contains:

```
sshClientPath begins with
```

She then compares the cause with the conditions. For example, machine policy must hold the unexpanded path as `REG_SZ`, a bootstrap response must match it character for character, and a value from an admin console organization is rejected.